After Claude asks to schedule an elevator inspection, a property-maintenance app creates the event and reports back with a plain line of chat: "done, id evt_123". Nothing in that line links it to the call it answers.

The Claude Messages API has a dedicated shape for this, the `tool_result` content block. It sits inside a message with the `user` role, and its `tool_use_id` must match the `id` of the earlier `tool_use` block, which held Claude's call. In Python, with `tool_use` being that block from the Anthropic SDK response:

```python
import json

result = {"event_id": "evt_123", "status": "created"}
result_message = {
    "role": "user",
    "content": [{
        "type": "tool_result",
        "tool_use_id": tool_use.id,
        "content": json.dumps(result),
    }],
}
```

Here `json.dumps` turns the dict into a JSON string for `content`. The message goes last in the follow-up request's `messages`.